Priya builds internal tools at a logistics company and wants Claude to look up shipment notes. She has spent an afternoon typing nested JSON by hand to describe each function, and a misplaced bracket has broken her server twice.

The official MCP Python SDK, the Python library for building Model Context Protocol servers, removes that work. Priya writes each tool as an ordinary Python function and puts a decorator on it. The SDK then generates the complete tool schema, the description Claude needs in order to know when and how to use the tool. In version 1 of the SDK, installed with `"mcp[cli]<2"`, her tool looks like this:

```python
from mcp.server.fastmcp import FastMCP
from pydantic import Field

mcp = FastMCP("ShippingMCP", log_level="ERROR")
notes = {"S-100": "Leave at loading dock."}

@mcp.tool(
    name="read_shipment_note",
    description="Return the note for a shipment as a string."
)
def read_note(
    shipment_id: str = Field(description="Id of the shipment")
):
    return notes[shipment_id]
```